# Questions about type errors in Claude Code's JavaScript and TypeScript edits

**Claude's edits sometimes leave a missing import that I only discover at build time. Which feature helps?**

A code intelligence plugin does. It gives Claude the kind of live diagnostics your editor shows, so Claude can catch the type errors and missing imports caused by its own edits before you run the build.

**Does it change how Claude finds code?**

Yes. The plugin also provides go-to-definition. Claude can locate where something is defined and where it is referenced by symbol, instead of searching for matching text.

**Which plugin covers JavaScript? Is it different from the TypeScript one?**

A single plugin, `typescript-lsp`, serves both TypeScript and JavaScript.

**What does it need on my machine?**

It needs a language server, the program that produces the diagnostics. For this plugin that is the `typescript-language-server` binary, and one npm command installs it together with the `typescript` package:

```
npm install -g typescript-language-server typescript
```

**When will I first see an effect?**

Claude Code starts the server the first time Claude edits a file with one of the plugin's extensions, so expect diagnostics only after such an edit.

**Will I get the same checks in a cloud session?**

No. These plugins work in terminal sessions. In a cloud session, Claude Code doesn't start plugin language servers, which leaves Claude without diagnostics and without code navigation.